A workshop facilitator commissioned a shared brainstorming app for Zoom. It works for some participants, but on one attendee's laptop certain features are absent, and the developer wants to know why.

The Zoom plugin in Anthropic's knowledge-work-plugins repository addresses this in its Zoom Apps SDK troubleshooting guide. The result of `config()` includes `unsupportedApis`, a list of what was unsupported. If it contains an API the app needs, the user's Zoom client is old, and the user needs to update it.

Missing Collaborate or Layers APIs point to host privileges or a client/version mismatch. The guide gives three steps: check `unsupportedApis` and `clientVersion`, ensure that the required features are enabled in the Zoom Marketplace, and test as the meeting host where required.